A product manager, Ilse, is planning the launch date of her company's inventory connector for Claude. Each warehouse customer reaches the remote MCP server at a different address, and she asks whether the team must first submit with a single address and change it later.

That detour isn't needed. In the Claude submission portal, a new submission can use any option under **Users connect to different URLs**, including **Multiple URLs** (a fixed set of labeled addresses that users pick from) or a **URL pattern** (a regular expression that each customer's own URL must match).

Two conditions affect Ilse's schedule. A listing that uses one of these options can be published only once it has the **Verified** label, and its review takes longer. She should leave room in the launch plan for both.